**Q: I assumed `test_message_renderer.py` in the claude-quickstarts Browser Use Demo just checks that ordinary chat messages display properly. Is that all it does?**

No, it goes well beyond ordinary messages. According to the test README of Anthropic's Browser Use Demo, `test_message_renderer.py` tests the MessageRenderer class in these areas:

- Initialization with various state configurations.
- Rendering of all message types: string, dict and ToolResult.
- Conversation history rendering with complex structures.
- Edge cases such as empty messages, None values and circular references.
- Error handling for malformed data, missing fields and exceptions.
- Unicode and special character handling.
- Performance with large messages.

The README puts the file at about 300 test cases, and `pytest tests/test_message_renderer.py -v` runs it on its own.